**How the Common Room plugin refers to a user's own tools**

One user may connect Google Calendar and another Outlook / Microsoft 365 Calendar, so a plugin file needs a way to mean "whichever tool is connected for this kind of job." The partner-built Common Room plugin, found in the anthropics/knowledge-work-plugins repository on GitHub, handles this by writing a category name with two leading tildes. Its files say `~~calendar` for the connected calendar and `~~conversation intelligence` for the connected conversation intelligence tool. The general pattern for these placeholders is written `~~category`.